Who at a weather-data API company can do absolutely everything on the organization's security review screen in claude.ai? The lead developer needs that list for a runbook, and she has noticed that their custom roles show no setting for this screen.

Three sources give full control of the Security posture page: the **Owner** role, the **Primary owner** role, and a custom role with **Owner access**, which is a row on the role's **Admin permissions** tab. Members with any of these can see the page, attest on it, clear attestations, and turn it off and on.

When custom roles have no **Security posture** row, as in her organization, those three are the only roles that give access to the page. The custom-role route works only for members whose role type on the Members page is **Custom**, and Security posture must be available to the organization.